A prompt in an MCP (Model Context Protocol) server defines a set of user and assistant messages that clients can use directly. The exchange is simple: the client requests the prompt, and the server responds with a list of messages. That list is in a form that can be sent straight to Claude, so the client receives the server author's instructions as ready-to-use messages.